"Will turn eighty cost us eighty turns' worth of storage?" asks the developer of a screenplay co-writing tool. Sessions run long, and she assumes that keeping the conversation reusable means paying to save all of it again after every scene.

Prompt caching on the Claude API does not bill that way. Cache writes cover only the delta past the highest cache hit, which is the furthest point in the prompt that was served from cache. In a healthy conversation loop, `cache_creation_input_tokens` in the response's `usage` object should roughly equal the previous assistant output plus the newly appended input: here, Claude's last scene and the writer's latest note. The earlier conversation appears in `cache_read_input_tokens` instead.

She can compare `cache_creation_input_tokens` with the size of that last exchange on each request. A value near the full conversation size every time signals a problem.